# Letter to a colleague: deploying Bundle configuration from version control

You asked what to watch for when a pipeline pushes our Bundles, with their instructions and credentials, through the Claude Tag API. It is a beta limited to Claude Enterprise organizations, and four behaviors should shape your design.

First, treat the step that creates a Bundle differently from the rest. The API has no `Idempotency-Key` on any endpoint, and sending the create request twice leaves two Bundles. After a timeout or a `5xx` error, pause briefly, list the Bundles, and resend only if yours is absent. Every other change can be repeated safely.

Second, the pipeline can erase someone else's work. If another caller edits a Bundle's instructions or a setting after we read it and before we write, our write replaces theirs. The last write wins, and no request carries a precondition that could stop it. When their change lands while our request is running, ours can instead return a `409` conflict error, so handle that outcome too.

Third, pushing unchanged configuration is almost always silent, because a request that alters nothing writes nothing. Secrets are the exception. Any request that sends a credential's secret moves that credential's `updated_at` (`updatedAt` in Java and PHP, `UpdatedAt` in C# and Go). Sending secrets on every deploy would make each credential look freshly edited each time.

Fourth, don't let the error handler crash on a code it has never seen. The values of `error.details.error_code` may grow at any time, as may several `type` fields in responses. Accept an unrecognized value as a plain string, and for an unknown `error_code` decide what to do from the HTTP status.